For an aquarium's feeding-log summarizer, a Python developer copies an identity token out of a terminal before each test run against the Claude API. The virtual machine already runs a SPIRE Agent, so the program could ask for the token itself.

The py-spiffe library does this. `JwtSource()`, imported from `spiffe`, connects to the SPIRE Agent socket that `SPIFFE_ENDPOINT_SOCKET` names. `fetch_svid` returns a JWT-SVID, the signed token holding the workload's SPIFFE ID, and `svid.token` is the string that Anthropic's Workload Identity Federation exchange needs.

```python
from spiffe import JwtSource

jwt_source = JwtSource()

def fetch_jwt_svid() -> str:
    svid = jwt_source.fetch_svid(audience={"https://api.anthropic.com"})
    return svid.token
```

The braces matter, because `audience` takes a set of strings. The function then goes to the Anthropic Python SDK as the `identity_token_provider` argument of `WorkloadIdentityCredentials`.